**How long does an Enterprise Admin API key last? I figured it would time out eventually, especially now that we have IP restrictions on.**

It won't time out. In a Claude Enterprise organization, an Enterprise Admin API key has no expiration. Turning on the IP allowlist (beta) doesn't change that, because the allowlist restricts where a key works and has no say over how long it works. When the key covers only your organization, its Admin API calls from addresses outside your listed IP ranges are denied, but the allowlist never makes the key itself age out.